**Q: Our finance team dreads month end. Has anyone shown Claude speeding up the close, with real numbers?**

Campfire, an accounting software provider, is one case. Anthropic's article "Building AI agents for startups," published November 3, 2025, reported that Campfire used Claude through its Ember AI chat interface to help accounting teams get through their monthly close faster. The figures Anthropic gave were 3 days cut from the close timeline, 90% less time spent on bank reconciliation, and 50% faster reporting. Anthropic presented Campfire as an example of agents removing operational busywork, so that a lean team gets time back without adding headcount.